A developer on a restaurant ordering platform wants a migration assistant whose tool calls can stop for a person's go-ahead, and was about to write her own gate around each one. Claude Managed Agents offers the `auto` permission policy, under which a call can pause for your approval. It needs Java SDK 2.63.0 or later. Set it once as the default of the agent toolset, on the `AgentCreateParams` builder passed to `client.beta().agents().create`:

```java
.addTool(BetaManagedAgentsAgentToolset20260401Params.builder()
    .defaultConfig(BetaManagedAgentsAgentToolsetDefaultConfigParams.builder()
        .permissionPolicy(BetaManagedAgentsAutoPolicy.builder().build())
        .build())
    .build())
```

`BetaManagedAgentsAutoPolicy` is built with no fields set and handed to `.permissionPolicy(...)`, which sits inside `.defaultConfig(...)`. All three classes are in `com.anthropic.models.beta.agents`. Her application's event loop, which streams the session's events, answers any call that pauses.